Activity for a whole organization over a date range and activity for each user on one day come from different Claude API calls. The organization-wide summaries are at `GET /v1/organizations/analytics/summaries`, named Get Activity Summaries. The per-user view of a given day, paged with a cursor, is at `GET /v1/organizations/analytics/users`, which the beta reference names List User Activity.